The Zoom Video SDK UI Toolkit offers individual UI components, such as the control bar shown by `showControlsComponent()` and the chat panel shown by `showChatComponent()`. The `ui-toolkit/web` skill in the partner-built Zoom plugin places an ordering constraint on them in its must-remember rules: never call components before `joinSession`, the method that starts a video session.